A real estate agent named Marco wanted help with client texts, but his work in GoHighLevel also involves appointments, open deals and invoices. He wonders whether a messaging plugin would leave all of that out of reach.

The marketplace listing for Conversations & SMS for GoHighLevel says it would not. According to that listing, the plugin gives access to all MakeBox tools for GoHighLevel, not only the ones for conversations. MakeBox puts the total at more than 700 actions, and names contacts, calendars, deals, workflows, invoices, emails, social posts and AI agents among the areas covered, with more besides. Despite the plugin's name, Marco would get the calendar, deal and invoice actions along with the conversation ones.